**Q: Getting a 413 `request_too_large` when creating a Claude message batch. I'm well under 100,000 requests. Ideas?**

Check the size in bytes. The Message Batches API limits a batch to 100,000 requests or 256 MB in total, whichever you reach first, and going over 256 MB can produce exactly that 413 `request_too_large` error. A modest number of requests can still exceed the limit when each one carries a lot of content.

Measure the full batch request you are sending. If it is above 256 MB, split the work into multiple smaller batches, each under the size limit, and submit them separately.